# Migration note: prompt caching numbers when moving from Claude Sonnet 5 to Claude Sonnet 5.5

Teams that switch Sonnet versions on the Claude API should refresh their caching assumptions. All figures here come from Anthropic's 20-issue triage job.

**The saving from caching.** On Claude Sonnet 5, switching prompt caching on cut the average session from $3.36 USD to $0.57 USD, or 83% (August 19, 2026, three runs each way, `max_tokens` at 700). Claude Sonnet 5.5 shows 86% at list prices as of October 12, 2026, with its three sessions between 86% and 87%. That figure re-prices recorded tokens instead of running uncached. The gain is a price effect: apply the launch cache-read price of $0.20 USD per million tokens and the saving drops to 82%.

**Thinking.** These requests set no thinking option, so each model kept its default. Claude Sonnet 5 used thinking in roughly a third of requests, cached (40 of 120) or not (41 of 121), and Claude Sonnet 5.5 used it in 38%.

**Back-to-back turns.** On Claude Sonnet 5.5 the 5-minute cache duration averaged 19% below the 1-hour duration with no pauses. The three runs ranged from 3% to 32%, and the higher 1-hour write price predicts about 20%. With 2-minute pauses, every run came in 21% to 24% below.

**Occasional long pauses.** A keep-alive request refreshes the 5-minute cache during a gap; these were sent with `max_tokens: 1`. On Claude Sonnet 5.5, with pauses of 6 to 32 minutes, keep-alive averaged 16% under the 1-hour setting when 5% of turns paused and 8% under when 10% did. Re-billing each session's own tokens at 1-hour prices gave 15% to 16% and about 10%. On Claude Sonnet 5 the matching results were 7.7% less and about the same, and the 1-hour duration is the setting to use there.